Editors on deadline use an agent that checks names and dates against a newspaper's archive. They scroll past message after message of stated intentions, and the verdict sits at the bottom of the last one.

Claude Opus 5 narrates readily during agentic work and tends to announce its next move. It benefits from explicit guidance on communicating mid-task, so the developer describes the cadence and shape in the prompt:

```text
Before your first tool call, say in one sentence what you're about to do. While working, give a brief update only when you find something important or change direction. When you finish, lead with the outcome: your first sentence should answer "what happened" or "what did you find," with supporting detail after it for readers who want it.
```

The prompt asks for one opening sentence, sparse updates, and a final message that puts the result before the detail.